**We moved our OIDC Discovery Provider to a new hostname, registered that URL with Anthropic, and now exchanges fail. What did we miss?**

Look at `jwt_issuer` in the SPIRE Server configuration. That setting becomes the `iss` claim in the JWT-SVIDs SPIRE issues, and a mismatch between it and the URL registered as the Anthropic federation issuer is the most common SPIRE-side cause of a failed Claude API token exchange.

Fetch a token with `spire-agent api fetch jwt`, decode the payload, and compare `iss` with the issuer's `issuer_url`, for example `https://oidc-discovery.prod.example.com`. If they differ, make them the same. If they already match, the Claude Console's authentication history page at `platform.claude.com/keys/workload-identity?tab=history` shows the deny reason.